**Remote MCP server or GitHub repo: ways into the Claude directory**

A developer submitting one remote MCP server to the Claude directory points to that server, a path called a single MCP connector. A developer combining MCP servers and skills puts them on GitHub and submits the repository, a path called a plugin bundle. These are the two submission options in Anthropic's directory submission portal for Claude plugins.